**The dialog box that appears when you publish**

You have finished testing a Linked billing app (Claude Platform OAuth, beta), client authentication is set up, and Anthropic invoices your organization for API usage in place of prepaid credits. A first click in the Claude Console brings up a dialog box, and a second click inside it makes the app live. Nothing goes to Anthropic for review afterward. The button that you click each time carries the same name, **Publish app**.